Lucía runs a remote MCP (Model Context Protocol) server for partner companies. She keeps a wiki page with its address, required headers and supported protocol versions, and partners retype those values by hand.

A Server Card (SEP-2127) holds that information in machine-readable form. It is a JSON document at `<mcp-url>/server-card` that describes a remote server's URL, headers and protocol versions. For a server at `https://example.com/mcp`, the card sits at `https://example.com/mcp/server-card`.

The MCP Inspector CLI works with cards in two ways. Partners can connect from the card with `--server-card`, and Lucía can check how her card is hosted with `--method server-card/check`:

```bash
mcp-inspector --cli --server-card https://example.com/mcp/server-card --method tools/list
mcp-inspector --cli --method server-card/check https://example.com/mcp/server-card
```

The first command connects to the server. The second prints a report without connecting to it.